**Picking the advisor prompt per request**

*We already tag incoming jobs as "code" or "retrieval". Can that tag decide which advisor prompt our Claude Haiku 4.5 executor gets?*

Yes, that is one of the two recommended ways to handle mixed traffic with the Claude API's advisor tool (beta), where a fast executor model consults a stronger advisor model. Anthropic's alternative Haiku system prompt block is meant for workloads that are predominantly coding or write tasks, and it replaces the standard suggested timing and advice blocks rather than being stacked on them. With a workload-type signal you already compute, send the alternative block for "code" jobs and the standard blocks for "retrieval" jobs. Without such a signal, a workload that mixes coding with substantial lookup or retrieval should stay on the standard blocks.